**My manager wants a risk summary for bumping our Messages API service from Claude Opus 5.5 to 5.6. What goes in it?**

Start with what stays put. Prices are identical between Claude Opus 5.5 and Claude Opus 5.6, and your settings for thinking and for tool choice carry over.

Two items belong at the top of the risk list:

1. **Data retention.** Claude Opus 5.6 has a data retention requirement, and a request that doesn't meet it can return a 400 error.
2. **Edits to earlier turns.** Find out whether your code alters past messages in a conversation. When you send thinking blocks back to Claude Opus 5.6, earlier turns must stay unchanged, or the request can get a 400.

On the Claude API, the ID changes from `claude-opus-5-5` to `claude-opus-5-6`.